A developer of an invoice-processing agent looks at the saved conversation after a long run and finds forty identical reminders in it. Worried about paying for all of them, he begins writing a cleanup function that strips out the old ones.

The function isn't needed. His reminders to Claude Fable 5.1 are turn-scoped system messages: `role: "system"` entries in `messages` with `clear_at: "next_user_message"`, a Claude API beta that requires the header `mid-conversation-system-clear-at-2026-08-21`. The API clears each copy once a later user message exists. A cleared copy stays in the array, but the model doesn't see it and it costs no input tokens.

The correct routine is to append a fresh copy on every turn and leave all earlier copies in place, unchanged. Removing them would count as editing earlier turns, which invalidates the thinking blocks that followed.